**Finding the status, model ID, and provider message behind a failed Outlook message**

Three details help diagnose a failed Claude for Outlook message on a third-party platform: the HTTP status, the model ID that Outlook requested, and the gateway's or cloud provider's own reply. They appear on the `status` line, on the `model` line, and under `Raw error`, respectively. To read them, copy the error's details and paste them into a text editor. The control for this is beside the error, labeled Copy error details or shown as a copy icon.